Puzzled by an HTTP 403, the author of a newsroom fact-checking service points out that its service account is an administrator. Calls to Claude succeed, but listing the organization's members fails.

In Workload Identity Federation on Claude Platform, two settings combine. A federation rule, which mints a token from an identity provider's JWT, has an `oauth_scope` that acts as a ceiling the token can never exceed. The target service account has an `organization_role`, either `developer` or `admin`, which determines the scopes a rule can grant. Effective permissions are the intersection of scope and role.

Her rule uses `workspace:developer` and targets an `admin` account, which yields Claude API access in the rule's workspace only. The scope caps the token below the role. Reading members through the Admin API takes a rule with `org:admin`, which must target an account with `organization_role=admin`.